**Can I save the admin token once and keep reusing it?**

Q: I'd like to store the `org:admin` access token in our CI secrets and leave it there for all future Enterprise Frontier Safeguards customer-owned storage jobs. Does it keep working?

A: Plan on replacing it. The access token that authenticates Admin API requests for Enterprise Frontier Safeguards (EFS, in beta) customer-owned storage is short-lived, so a stored copy won't last. When a request returns a 401 error, get a new token with the `org:admin` scope from an account that has the admin role, put it in `ANTHROPIC_AUTH_TOKEN`, and send the request again. This holds for cURL, the `ant` CLI, and the Python, TypeScript, C#, Go, Java, PHP, Ruby, and Rust SDKs.